**I assumed Claude Desktop just trusts whichever CAs my git trusts when it clones a plugin marketplace. Is that right?**

Only in some setups. When git's system-level configuration names a certificate file in `http.sslCAInfo`, Claude Desktop on 3P hands git a copy of that file with the certificate authorities that Claude Desktop distrusts removed.

On macOS with Apple's git, the same filtering is applied to git's default certificate file. Git there still accepts a certificate that macOS itself trusts.

In other cases, for instance when git uses the certificate store of Windows or Linux, Claude Desktop leaves git's trust unchanged.